An engineering manager trying Anthropic's "Ship Your First Managed Agent" workshop goes looking for the blank form that the agent fills in when it writes up an incident. She wants to check that it suits both her boss and her engineers. No such form exists. The workshop's `postmortem-report` skill, a set of instructions for writing the postmortem PDF, tells the agent: "You build the PDF yourself, in your sandbox. There is no template."

The skill sets a design goal with two readers in place of a layout. A director should understand the event in one minute, and an engineer should be able to check every claim. The agent chooses the design within the skill's rules on content and length, so the manager can judge the finished PDF against those two tests.